`waypoints/intervention_metadata.json` is the file that the research step of the Clinical Trial Protocol skill (in Anthropic's anthropics/healthcare repository) reads first. From it, Claude loads seven items: the intervention name, its type (device, drug or biologics), a description, the indication, the target population, the initial context and the discovery clarifications. Loading this metadata is the opening action of the step's execution flow, ahead of any regulatory research.